With `registration_pending`, the Plugins API for Claude Enterprise organizations reports an upload that finished only in part. The code appears in `error.details.error_code` on a `503` response. The uploaded files were stored, but the plugin's skills could not yet be made available to members. A `503` from this API is usually a temporary failure, and this code distinguishes the case in which the files have already been saved.